After upgrading the Zoom Probe SDK, renderer option names and report field names deserve a second look, since API and option naming can drift from one version to another. Names should be validated against the current Probe SDK reference, and assumptions about browser compatibility should be compared again with the current docs. These cautions are given by the Probe SDK 5-Minute Preflight Runbook in the partner-built Zoom plugin of Anthropic's knowledge-work-plugins GitHub repository.